Flow charts, Gantt charts and other visual diagrams can be produced from text and images by writing a prompt in Claude, with the output created in FigJam. Anthropic described this on January 26, 2026, when it announced interactive connectors, which are tools that show up in a Claude conversation via MCP Apps. The capability comes from the Figma connector.